**Q: New Claude Projects beta on Enterprise: who enables it, and where?**

An Owner can turn it on in Organization settings > Projects. This applies to both Claude Team and Enterprise plans, where Anthropic announced the new Projects in beta on November 30, 2026. Projects is the feature in which Claude takes related work sent in one conversation and runs it as parallel threads. It works for eligible organizations, and Anthropic's admin Help Center article covers eligibility and setup.